An analyst on a finance team who codes on the side wants to add a new chart to the Financial Data Analyst, the quickstart in anthropics/claude-quickstarts that analyzes financial data through chat with interactive visualization. He needs to know how to run it and which charting library to reach for.

The repository's CLAUDE.md guide lists four commands, which install dependencies, start the dev server, lint and build, in that order:

```bash
npm install
npm run dev
npm run lint
npm run build
```

For the chart, the guide specifies the Recharts library for data visualization. His code should be strict-mode TypeScript with proper type definitions, written as function components with type annotations. Any state the chart needs is managed with React hooks.